**Briefing: Outtake and its Recon Agent**

**The document.** "How Outtake built a cyber investigator on Claude" was written by Michael Segner and published by Anthropic on July 22, 2026. It is an entry in the series "How startups build with Claude," which looks at how startups are changing their industries with AI. Its subject is the Recon Agent, a long-running autonomous cyber investigator that Outtake built on Claude with two Anthropic products, Claude Code and the Claude Agent SDK.

**The company.** Outtake, an AI cybersecurity platform, was founded in 2023. Its founder and CEO is Alex Dhillon, who previously worked on Palantir's moonshot team. The platform runs fleets of AI agents that detect, investigate, and dismantle threats against its customers autonomously. Leading AI labs, major hedge funds, and US federal agencies are among those customers.

**Growth.** The July 2026 profile reports three figures:

- Annual recurring revenue grew 6x year-over-year.
- The customer base grew more than 10x year-over-year.
- Outtake scanned 20M+ potential cyberattacks in 2025 alone.

**What "long-running" means here.** An investigation can require the Recon Agent to work on its own for an extended period. At the time of publication, the median session lasted 16 minutes, and sessions routinely ran to an hour or longer. The longest run up to that date took two hours of agentic work before the agent returned its results.